Suppose a chat interface streams a reply from Claude Sonnet 5.6, shows nothing for a while, and then receives a description of the model's reasoning. On the Claude API this sequence is expected for both Claude Sonnet 5.6 and Claude Opus 5.6: first a wait without text, then the summary, delivered through `thinking_delta` events. The remaining parts of the response aren't held back, so progress updates and the answer stream as they usually do. The setting that produces this pattern is `display: "summarized"`, which returns a summary in place of the raw thinking.